Nadia, an IT technician, tests a new read restriction by asking Claude to print a file from another user folder with a shell command. Her Mac refuses it. A Windows PC asks her first. A script that opens the same file on Windows runs without a question.

All three results fit `blockReadsOutsideWorkingDirectories` in Claude Desktop on 3P (third-party), the managed key that keeps Claude's file tools from reading outside a Code session's working directories. Shell commands are only partly limited. Where Claude Code's sandbox runs, most reads in user folders are refused; `allowedWorkspaceFolders` turns that sandbox on for macOS, and for Linux and WSL2 where bubblewrap and socat work.

Elsewhere, Claude Code asks if it spots such a read, unless Auto mode's check runs on Anthropic's API and decides. Claude Code cannot see what a script or program reads, which accounts for Nadia's third result.